A threshold of 40,000 tokens in a 0.x tool runner cannot be copied unchanged into the `anthropic` Python SDK 1.x, while 100,000 can. The old `context_token_threshold` from `compaction_control` becomes the trigger for server-side compaction (a beta), and the API accepts nothing smaller than 50,000 there. So 40,000 is rounded up to the minimum, and the number goes into a `compact_20260112` edit inside `context_management`:

```python
runner = client.beta.messages.tool_runner(
    ...,
    betas=["compact-2026-01-12"],
    context_management={"edits": [{"type": "compact_20260112", "trigger": {"type": "input_tokens", "value": 50_000}}]},
)
```